Customers want a PDF, while business owners sometimes need a file they can edit, so a proposal should go out as both PDF and DOCX every time. To keep pages from getting separated, the footer carries page numbers and the proposal number. Figures in the price table are right-aligned and shown as currency, the owner's logo and colors appear when available, and a document longer than two pages gives the signature block a page to itself. All of these are formatting rules of the proposal-builder skill in Anthropic's Small Business plugin.